The `cold-start-interview` skill of Anthropic's litigation-legal plugin, found in the claude-for-legal repository, gives Claude two rules for missing information while it builds a user's practice profile (the file of setup answers). Claude is not to pretend that gaps aren't there: "Better to leave `[PLACEHOLDER]` honestly than to invent a threshold." Claude is also not to fight the user. If the user says "I don't have that yet," the instruction is to note it and move on.